**I'm writing `_state.json` from scratch for a new hill-climb. What do I type in for `harness_sha`?**

Nothing. In the eval hill-climbing loop for a Claude-powered app (`/claude-api hillclimb`), that value has a single author: the eval runner, which writes it when you run it with the `--approve-harness` flag. Never enter or edit it by hand.

It sits beside `harness_paths`, the list of files that make up the eval harness, such as the run script and the grader:

```json
{ "harness_paths": ["eval/run-eval.mjs", "eval/grade.mjs"] }
```

To get `harness_sha` into the file, run the runner with `--approve-harness` and let it fill the value in.